A fleet-tracking company registered its CI provider once with Anthropic and used that one registration for two things: an administrative automation and ordinary deploy jobs. Now its provisioning script cannot update the registration.

The registration is a federation issuer (`fdis_...`) in Claude Platform's Workload Identity Federation (WIF), and federation rules bind issuers to service accounts, which are non-human identities. Through the Admin API, an OAuth caller cannot update an issuer that backs a rule whose `oauth_scope` is anything other than `workspace:developer` or `workspace:inference`, such as `org:admin` or `workspace:manage_tunnels`. The administrative rule is what blocks the script's `POST` to `/v1/organizations/federation_issuers/{issuer_id}`.

An arrangement worth considering is a dedicated issuer for the bootstrap rule, meaning the rule that lets a workload manage the WIF configuration. With that rule on its own issuer, the issuers behind workspace-scoped rules stay updatable through the API.